`/code-review` is a built-in Claude Code skill, and it is one of two options that the Claude Code team names for having a second agent review code produced in a loop; the other is Code Review for GitHub. The team recommends a second agent for code reviews because a reviewer with fresh context is less biased and is not influenced by the main agent's reasoning. In the team's words, "Loops that write code need loops that check it."